Two groups of keys outlast the main cleanup of a `limited` cloud sandbox: those issued by the organization running the session, and those issued by organizations it has listed as trusted. Ownership explains why. Each key's organization ID is compared with the session organization's ID, and only a mismatch that the trusted list doesn't cover marks an API key for removal. A token that triggers a Claude Code routine in a trusted organization gets no such pass and is treated as foreign. This selective removal is how the six "Find and move the calls" migration steps work in the Claude Managed Agents beta.